# What a cost ratio is made of: Claude Opus 5.5 effort levels for finance readers

An engineering team may report that lowering effort on Claude Opus 5.5 cuts coding costs sharply. Effort is a per-request setting on Claude Platform that exchanges cost for intelligence. Three things determine how far to trust the claim: the ratios, the pricing method and the robustness check.

## The ratios

On Anthropic's subset of the SWE-bench Pro coding benchmark, with `high` as the reference:

| Effort | Cost per task | Score |
| --- | --- | --- |
| `low` | about a third | about 8 points lower |
| `medium` (default) | about 70% | about 2.5 points lower |
| `xhigh` | 2.5 times | about 1.4 points higher |

Each ratio was calculated before costs were rounded.

## The pricing method

An agent's task consists of many requests, and prompt caching meters reused prompt tokens differently from new ones. Anthropic modeled this as a customer's organization would be metered. The prompt carried over from earlier requests was priced as a cache read, and the tokens that a request added were priced as a 5-minute cache write. The inputs were the usage records of the runs themselves, and a customer ledger served as the cross-check.

## The robustness check

Because SWE-bench Pro is public, a model could reproduce parts of tasks met in training. Anthropic removed the problems that a model judge flagged for strong signs of such recall. It then recounted the effort comparisons along with those for caching, model choice, upgrades and re-running failures. All kept their direction, ties stayed ties, score gaps changed by less than 2 points, and no cost ratio shifted more than 11% of its value. Recall is not excluded by this, since the unflagged problems might also have appeared in training.

For a forecast, measure the ratios again on the team's own tasks.